**What exactly makes the `ant` CLI decide it's talking to Claude Models on Google Cloud (Anthropic managed)? Every machine here already has Google's standard project variable set.**

That variable alone won't switch it. The CLI uses Claude Models on Google Cloud (Anthropic managed) when one of three settings is present:

- The project (`--google-cloud-project`)
- The workspace ID (`--google-cloud-workspace-id`)
- The location (`--google-cloud-location`)

Setting `GOOGLE_CLOUD_PROJECT`, the base URL (`--google-cloud-base-url`), or the two together isn't enough.

To opt in without flags, export variables the CLI picks up:

```bash
export ANTHROPIC_GOOGLE_CLOUD_PROJECT="my-project-id"
export ANTHROPIC_GOOGLE_CLOUD_WORKSPACE_ID="wrkspc_01AbCdEf23GhIj"
```

Update the CLI to the latest version first. A version without support ignores the `ANTHROPIC_GOOGLE_CLOUD_*` variables, then either sends the request to the Claude API with another credential you've set up or fails with an authentication error.